**Review comments on a team's draft setup note for Claude Code computer use**

Computer use is the Claude Code feature that lets Claude click, type, and see the screen. In the CLI it needs macOS 14 or later and an interactive session. Four lines in this Team-plan draft need correction.

> "It works on our Team plan just as it does on Max."

Pro, Max, and Ultra plans have computer use. On Team and Enterprise it is in public beta, requires Claude Code v2.1.336 or later, and works only after an Owner turns it on for the organization.

> "Install the computer use server, or skip this if it's already on by default."

Nothing needs installing, and the default is off. The server is a built-in MCP server named `computer-use`. In a project where it shows as disabled, run the command below, select `computer-use`, choose **Enable**, and answer **Turn on** if **Turn on computer use?** appears.

```text
/mcp
```

> "Once enabled, Claude does everything through the screen."

Screen control comes last because it is the broadest and slowest option. Claude prefers an MCP server for the service, then Bash for shell commands, then Claude in Chrome for browser work if that is set up. Computer use handles native apps, simulators such as the iOS Simulator, and tools without an API.

> "All app approval prompts look the same."

Apps with broad reach carry an extra warning. Terminal, iTerm, VS Code, Warp, and other terminals and IDEs show "Can run commands on your computer." Finder shows "Can open, change, or delete any file, and run apps and scripts." System Settings shows "Can change system settings."